**What the token endpoint must be told**

To redeem a callback code in Sign in with Claude (beta), a back end states which kind of grant it presents, proves that it started the sign-in, and identifies itself. The grant is described by `grant_type` (value `authorization_code`) and `code`. The PKCE proof is `code_verifier`, sent with `redirect_uri`. An app that uses a client assertion, a JWT from its identity provider, identifies itself through `client_id`, `client_assertion_type` and `client_assertion`. These seven JSON fields form the token request. Apps built on an authentication library need caution, because the library might skip security checks if a hand-written request replaces its own.